At 100M+ rows, a table counts as very large, and its profiling queries run on a sample unless the user asks otherwise. Someone who requires exact counts for such a table should say so when requesting the profile. The threshold and the sampling default are stated in the tips for `/explore-data`, the dataset profiling skill in the Data Analyst plugin that Anthropic publishes in its knowledge-work-plugins GitHub repository.